A cloud engineer at a retailer has moved the company's Claude traffic to a new gateway and updated the address that Claude Desktop should use. Twenty minutes later, a colleague's open session is still talking to the old gateway, and he suspects the save failed.

The save can be fine. In Claude Desktop 3P managed by the Enterprise Admin Console, Anthropic's hosted configuration site, connection and credential settings never change in a running session. The model list is the one exception.

The new gateway takes effect after a relaunch. Users have 24 hours by default to relaunch, after which the app requires a restart. If he wants the restart required sooner, he can lower **Configuration relaunch window** on the **Telemetry & updates** page; with 0, the app requires it as soon as it sees the change.